The dashboard for a parking-permit help assistant groups Claude API calls by the part of the organization that handled them, and a small "blank" group keeps appearing. Its developer traces those rows to two sources: a nightly script that lists team members, and calls rejected with a 401 error.

Both cases are expected. The dashboard reads the `anthropic-workspace-id` response header, which names the workspace (a division of the organization's API usage) that the API key or access token resolved to. The Claude API leaves this header out in two situations:

- The credential doesn't resolve to a workspace, as on Admin API requests like the member-listing script.
- The request fails before authentication completes, as with a 401 error.

The fix is to treat the header as optional and to give those rows their own label, such as "no workspace", instead of reporting them as lost data.